The onboarding checklist at a grocery co-op includes the step "remember to switch on each new plugin," and people keep forgetting it. Their plugins live in one company-owned marketplace (a collection of plugins) in Claude Enterprise.

The Plugins API removes that step with a marketplace-level default. `POST /v1/organizations/plugin_marketplaces/{marketplace_id}` sets `default_installation_preference`. Any plugin in the marketplace that has no organization-wide setting of its own then reports that value as its `organization_installation_preference`, and plugins added afterward do too.

```python
client = anthropic.Anthropic()

marketplace = client.organization.plugin_marketplaces.update(
    "marketplace_01Lp8uM5qS1yG6tV3aW4kQ7r",
    default_installation_preference="available",
)
print(marketplace.default_installation_preference)
```

This Python SDK call needs an Enterprise Admin API key with `write:plugins` and returns the marketplace. It accepts organization-owned marketplaces, whether `manual` or synchronized from a repository. Pointing it at a member's personal marketplace produces `403`. The API serves Claude Enterprise organizations only.